**`ByteArrayContent` request bodies in the Anthropic C# SDK**

`ByteArrayContent` became the type in which custom HTTP handlers see the request body in version 13.10.0 of the Anthropic C# SDK, released on 2026-11-17. Before that release, handlers saw `StringContent`. The change was a performance improvement that let the client allocate less memory to send each JSON request. Switching the content type altered neither the bytes of the body nor the headers.